**Q: We ran the top Claude tier in our search grid at every effort level, and none met our quality floor. Keep trying smaller models for savings?**

No, stop searching for savings and report why. In a model × effort cost search, the top row is the highest cost-plausible new-generation tier, and the quality floor is the minimum eval score you registered before testing. That row doubles as a regime test. When all of it fails, your eval sits at or above the models' capability frontier.

The search assumes quality rises with tier at fixed effort, so lower tiers are presumed to fail wherever the top tier did. Upgrading is then a question of quality rather than cost, and your write-up of the migration should say so plainly.